Darnell's team spent months tailoring their coding assistant with project notes, editor add-ons, automated triggers and tool connections. The company is now moving its Claude billing to a cloud provider, and he has begun budgeting time to rebuild everything.

The building blocks he relies on work in Claude Code on every provider. That list covers the CLI and the Agent SDK, the VS Code and JetBrains extensions, subagents, hooks, commands, skills, CLAUDE.md memory, plugins, MCP servers, checkpoints, sandboxing, Workflows, OpenTelemetry metrics, and the managed settings file. Darnell should concentrate his review on the three items with provider-specific differences: MCP servers, subagents, and commands. Connectors from claude.ai, for example, load only when a claude.ai subscription is the active authentication method, and `/design-sync` and `/import` are unavailable on cloud providers.